**Q: I've only managed to name about half the addresses in my sheet so far. What happens to the rest when I import it into TRES, and does it tidy up messy cells?**

The unnamed rows are left out. The tres-import-contacts skill in the TRES Finance plugin for Claude Code skips any row with a blank or missing Contact Name, on the reasoning that you haven't identified that address yet and there's nothing to import. A row with a blank or missing Contact Address is skipped as well. For cleanup, the skill trims whitespace from the name, address and tag values. If the Contact Tag cell contains commas, it is split into multiple tags, each tag is trimmed, and empty strings are removed.